A Go file that already imports `github.com/aws/aws-sdk-go-v2/aws` would hit a name collision on adding the Anthropic Go SDK's package for Claude Platform on AWS, which is in beta. Renaming the Anthropic import at the point of import solves it, and the conventional name is `anthropicaws`:

```go
import (
	anthropicaws "github.com/anthropics/anthropic-sdk-go/v2/aws"
	"github.com/aws/aws-sdk-go-v2/aws"
)
```

Types and functions are then written as `anthropicaws.ClientConfig` and `anthropicaws.NewClient`.